A transcript from a Claude Managed Agents session stays stored until you delete it, because a session is a stateful resource. This applies to sessions that use the async tools beta, in which the agent continues during tool calls. The data handling status for async tools is "not eligible" for zero data retention, abbreviated ZDR, and only self-hosted Managed Agents under Legacy ZDR fall outside that status.